"Claude Creates Files" is the Anthropic announcement that the Claude Skills Cookbook recommends for seeing Skills in action. Skills are packages of instructions, executable code and resources that Claude loads for specific tasks. The cookbook says that these Skills power Claude's ability to create and edit documents directly in Claude.ai and the desktop app. The announcement is linked at https://www.anthropic.com/news/create-files.